For years Daniel has steered report output with a trick: he writes the first words of the model's reply himself, "Verdict:", and lets the model carry on from there. He is now building a code review bot on Claude Sonnet 5.5 and wants it to reason through each diff first.

The reasoning comes from extended thinking on the Claude API, in which Claude works through a problem in thinking blocks before its final answer. His trick is called pre-filling the assistant response, and it is incompatible: assistant responses cannot be pre-filled when using extended thinking on Claude Sonnet 5.5. Leaving out the `thinking` parameter is no way around it, because adaptive thinking is this model's default. Daniel drops the partial reply and states his wish in the user message, using the Python SDK:

```python
import anthropic

client = anthropic.Anthropic()
response = client.messages.create(
    model="claude-sonnet-5-5",
    max_tokens=16000,
    thinking={"type": "adaptive"},
    messages=[{"role": "user", "content": "Review this diff. Begin with 'Verdict:'. ..."}],
)
```